# Lenient input handling for a model-called tool

Arguments written by a model may not arrive in the expected shape. Anthropic's orchestration mode example for the Claude API (Python, `claude-opus-5-6`) shows a tolerant approach in its `Workflow` tool, which launches one subagent per subtask. The main loop passes `block.input.get("subtasks", [])` to `run_workflow`, which cleans the value first:

```python
def normalize_subtasks(raw) -> list[str]:
    if isinstance(raw, str):
        try:
            raw = json.loads(raw)
        except json.JSONDecodeError:
            raw = raw.splitlines() if "\n" in raw else [raw]
    if not isinstance(raw, list):
        return []
    return [task.strip() for task in raw if isinstance(task, str) and task.strip()]
```

| `subtasks` value | Normalized |
|---|---|
| `["scan src", "scan tests"]` | two subtasks |
| `'["scan src", "scan tests"]'` | two subtasks |
| `"scan src\nscan tests"` | two subtasks |
| `["", "  ", 7]` | none |
| key missing | none |

An empty outcome is the failure case: the tool answers "Workflow error: no usable subtasks were provided." and flags it as an error.

Too many subtasks is handled more gently. The list is sliced to `all_subtasks[:MAX_TOTAL_SUBTASKS]`, those run, and the result is not marked as an error. Its first line reports how many were left out and says to "rerun them in a follow-up Workflow call", so the orchestrator learns about the remainder.

Some calls never reach `run_workflow`. When a response ends at `max_tokens`, its calls are not executed and are answered with "cut off at max_tokens, so not run". A tool name that matches neither `Workflow` nor `bash` is answered with `unknown tool: <name>`. Both carry `is_error` true. In all of these cases the call still gets a `tool_result` bearing its `tool_use_id`, and the results for one response travel together in a single user message.